**Deleting, creating and paging Grafana folders**

Removing a Grafana folder together with the alert rules it contains takes the param `forceDeleteRules=true` on `DELETE /api/folders/{uid}`. A new folder is made by sending `uid`, `title` and `parentUid` to `POST /api/folders`, and an existing one is changed by sending `title`, `version` and `overwrite` to `PUT /api/folders/{uid}`. Listing uses `limit` as a page size that defaults to 1000, plus `page` and, for nested folders, `parentUid`, all on `GET /api/folders`. These details are from the grafana-api skill reference in Anthropic's claude-tag-plugins repository.